A chain of climbing gyms has two setups to look after, and its developer is sorting the upkeep into "automatic" and "mine." Claude reads class schedules through one Claude Enterprise MCP tunnel whose server certificate she signed with the company's own certificate authority (CA). A second tunnel, for gear inventory, got its server certificate from the setup component.

The first tunnel belongs in the "mine" column. With your own certificates, no job renews a server certificate that you issued, and requests fail when it expires. She has to track the expiry date herself and issue a replacement ahead of it.

The second tunnel is handled differently. When the setup component issues the server certificate, the manual add, check and renew tasks for your own certificates don't apply. Her job there is to check that renewal runs.